**Prompt review: a request for a clinical trial protocol**

A colleague proposed sending Claude this prompt, with the company's files attached:

```text
Write a Phase 2 protocol from these files.
```

**Comment 1: name the essentials.** A protocol request should state the drug, the condition and the planned primary endpoint, which is the main outcome that the trial measures. This version names none of them, and it doesn't mention the Clinical Trial Protocol skill.

**Comment 2: point to the template.** Add the company's protocol template as a Markdown (.md) file and tell Claude to follow it.

**Comment 3: add a checkpoint.** The prompt goes straight to drafting. Ask Claude to check the endpoint against similar trials and FDA guidance beforehand, report risks and alternatives with citations, and pause for confirmation. After the endpoint and sample size assumptions are confirmed, Claude can draft in the template.

**Comment 4: make the FDA guidance checkable.** Ask Claude to link and quote the guidance it relies on, so that a reader can compare it with the original. Claude may miss relevant documents, so someone on the team should also search the FDA's guidance.

Revised prompt:

```text
Use the Clinical Trial Protocol skill to draft a Phase 2 protocol for [drug] in [condition] from the attached files. Follow our template and save the draft as a Word document.

Our planned primary endpoint is [endpoint]. Before you draft, check it against similar trials and FDA guidance. List any risks and alternatives, and cite your sources. Link and quote the FDA guidance you use. Then wait for me to confirm the endpoint and sample size assumptions.
```

The resulting draft still needs expert review, since it is not medical, legal or regulatory advice.